# A handover conversation about release changes and grants

*Two operators of a self-hosted Claude Managed Agents deployment talk through a handover. Their agents use workload authorization grants (WAG), a beta feature that gets each agent an OAuth access token for protected MCP servers. Each grant is set up through a `wag` credential stored in a vault.*

**New operator:** An upgrade is scheduled. Do grants add any work beforehand?

**Outgoing operator:** Two things. Open the new release's `CHANGELOG.md` and look for changes to grants. Then pass those changes on to the administrator of each authorization server.

**New operator:** Suppose the upgrade goes badly. What comes first?

**Outgoing operator:** Before you roll back, save the API's record of every active `wag` credential.

**New operator:** Can I do that with my usual caller?

**Outgoing operator:** Only if it can read every vault. A caller with the `admin` role is one that can.

**New operator:** After the rollback, I might see an error that tells me to delete one of those credentials. Should I follow it?

**Outgoing operator:** No. Any credential whose record you saved stays where it is, and so does its vault, whatever the error says. Deleting or archiving a `wag` credential or its vault makes running sessions call the MCP server with another credential or none.

**New operator:** We keep both release archives. Which one has the full rollback steps?

**Outgoing operator:** Use the documentation in the archive of the release you're leaving, meaning the one that you upgraded to and now want to back out of.